The Zoom Plugin's Phone troubleshooting guide covers Zoom Phone data fields that are missing after migration, and it names three places to look. One is the code, which may expect only the old fields `call_logs` and `call_path`. Another is the endpoint path, which may still point to legacy call log URLs. The last is the webhook processor, which should be checked for support of `call_element_id` fields. The Zoom Plugin is a partner-built plugin for Claude.